**Comparing the LegalZoom plugin's `/review-contract` command and attorney-assist skill**

Contract review and attorney consultation are the two things that the LegalZoom plugin combines. The plugin is listed in the Claude plugin marketplace as AI-powered legal assistance, and it is meant for personal needs as well as business ones. Each service has its own entry point: a command named `/review-contract` and a skill named attorney-assist.

| | `/review-contract` | attorney-assist |
|---|---|---|
| Kind | Command | Skill |
| Purpose | Analyzes a contract | Connects the user directly to a LegalZoom attorney |
| Works from | A contract as PDF, DOCX or pasted text | Full conversation context |
| Main tasks | Classifies the agreement type, extracts the governing jurisdiction, evaluates key provisions | Verifies plan entitlements, matches the right legal specialty, compiles relevant documentation |
| What the user sees | Clauses flagged for negotiation, and a recommendation for attorney review when warranted | Real-time availability with named professionals and specific time slots |

The provisions that the command evaluates include liability, IP (intellectual property), confidentiality and payment terms, and the listing indicates that there are more beyond those four.

One condition attaches to the skill. A user needs a LegalZoom Business Attorney Plan to use attorney-assist, and checking the user's plan entitlements is among the tasks that the skill performs.

The two parts meet at the command's recommendation. When `/review-contract` advises attorney review, attorney-assist is the part of the plugin that reaches an attorney, and the conversation's full context goes along with the connection.